**Sizing comes before Section 9**

Section 9 of a generated clinical protocol is to be written only after the trial's sample size has been calculated. To prepare that calculation, Claude is directed to look up the primary endpoint in Section 3, titled Objectives and Endpoints, and the design of the study in Section 4, titled Study Design. The rule on ordering and the two lookups belong to Step 4, "Clinical Protocol Operations and Statistics", of the clinical-trial-protocol skill that Anthropic keeps in its life-sciences repository.